Before adding Claude-written itinerary tips to a ski resort's site, a consultant takes stock of the client's stack: an old Node.js API, a Deno script, a Nitro server and some functions on Vercel Edge Runtime. She needs to know what has to be upgraded.

One package serves all of them. The Anthropic TypeScript SDK is published on npm as `@anthropic-ai/sdk` and works from TypeScript or JavaScript.

```bash
npm install @anthropic-ai/sdk
```

The minimum versions to check against are these:

- TypeScript 5.0 or later
- Node.js 20 LTS or later, non-EOL (end-of-life) versions only
- Deno v1.28.0 or higher
- Bun 1.0 or later
- Nitro v2.6 or greater

Cloudflare Workers and Vercel Edge Runtime are supported as well. A Node.js API below version 20, or on a release that has reached end of life, falls outside the supported set and is the piece to upgrade.